**Q: Could someone paste a sample User-Agent from Claude's hosted browser? I'd like to know what to look for in my access logs.**

Here is an example from an Anthropic-hosted browser, the kind that some Claude products, including Claude Duet, use to complete tasks at a user's direction:

```
Mozilla/5.0 (X11; Linux x86_64) AppleWebKit/537.36 (KHTML, like Gecko; compatible; Claude-Agent/1.0) Chrome/154.0.0.0 Safari/537.36
```

It reads like an ordinary browser header, with `Claude-Agent/1.0` placed inside the second set of parentheses after `compatible;`. Treat it as an illustration only. Parts of the string other than the `Claude-Agent` token can change, so search your logs for that token and not for the whole line. A match alone doesn't prove the request came from Anthropic, because anyone can send this header.